**Retry code has to pass the messages a second time**

Say an agent hands a tool result to its message thread, a beta feature of Claude's Messages API, and an API error comes back before any response has begun. A retry can't assume that the result is still queued. It must supply the same messages again, because whatever was given to a call that fails ahead of the response's start is discarded. This dropping is the behavior of the SDK thread helper.